**Q: Could you walk me through the engagement points in lead-triage? A prospect replied to me six weeks ago and I'm wondering whether that helps their score.**

That reply scores 0. In the lead-triage skill from Anthropic's small-business plugin, the Engagement dimension runs from 0 to 25 and counts only HubSpot signals from the last 30 days. Older signals score 0. The points are:

| Signal | Points |
|---|---|
| Email reply in last 14 days | +15 |
| Email open in last 7 days (no reply) | +8 |
| Site visit in last 7 days | +5 |
| >3 outreach attempts, no reply | −5 |

A lead who replied ten days ago and visited your site yesterday would earn 15 plus 5, or 20 engagement points.